A finance colleague has nothing to do with an experimental workspace on Claude Platform, yet removing them from it isn't possible. The explanation is the role that they hold across the organization: organization billing. The same restriction covers organization admins. It lasts while the person holds the organization admin or organization billing role, and members with those roles can't be taken out of workspaces during that time.